When an employee works in Claude Code on their own machine while signed in with a Claude Enterprise account, the session transcript is captured. The same holds for on-machine sessions in Claude in Chrome, Claude Science, Cowork, Claude for Microsoft 365, and the Claude add-ins for Google Docs, Google Sheets, and Google Slides. Such sessions are called local sessions, and their transcripts are retrieved through the Compliance API local session endpoints.